A developer trying out Claude Code cloud sessions on a spare workstation lets the machine go to sleep overnight. After it wakes, the process that handled his sessions quits instead of carrying on.

This is the lost-contact exit of a runner in a Claude Code self-hosted environment, which is in public beta on Team and Enterprise plans. A runner that can't reach Anthropic for longer than its lease, for example while its host sleeps, can be removed from the environment. When a removed runner reconnects, it exits. Its log can show a `[runner:fatal]` line that contains `runner record gone server-side` or, after a longer outage, `poll auth failed`.

Waiting won't bring it back, because the runner doesn't register again by itself. He needs to restart it, unless it is an on-demand runner, whose single-use work order means it must not be restarted.